List RBAC Role Permissions is a beta endpoint of the Claude API that returns the permissions a given RBAC (role-based access control) Role grants. It is called with the GET method, and the ID of the role goes into the URL as the `rbac_role_id` path parameter, a string:

```
GET /v1/organizations/rbac_roles/{rbac_role_id}/permissions
```

The endpoint belongs to the RBAC Roles API, which is available to Claude Enterprise organizations only.